**Q: We're choosing where to try AI first. What separates the areas where it takes hold from the ones where it barely gets used?**

The 2026 State of AI Agents Report lists three conditions under which AI deployment succeeds: model capabilities are strong, deployment barriers are low, and employee adoption is quick. It also names three kinds of task that see minimal adoption: those requiring regulatory approval, those relying on dispersed tacit knowledge, and those needing capabilities AI can't handle. The report offers this alongside a finding from Anthropic's 2025 Economic Index, in which 44% of Claude's API traffic mapped to computer and mathematical tasks, as an account of why usage is concentrated in predictable places.